Game-design students at a university lab should reach only the Claude models their instructor picked, using the campus login they already have rather than keys emailed around.

IAM assumed roles for Claude in Amazon Bedrock provide this identity-federated access. The lab's AWS administrator creates an IAM role scoped to those Claude models, with two policies. The trust policy names the identity provider, which can be SAML, OIDC or AWS Identity Center. The permissions policy grants this action only on the allowed model ARNs:

```
bedrock-mantle:CreateInference
```

Each student then authenticates through the organization's identity provider and assumes the role. AWS STS (the service that issues temporary AWS credentials) returns credentials that the student uses to sign requests. A session lasts at most 12 hours, so a student returning the next day authenticates and assumes the role again.